A graduate student named Felix wants a step-by-step routine for turning a downloaded spreadsheet into a figure more ambitious than his usual plots. Lesson 33 of the Claude Academy course AI Fluency for Scientists (beta) gives one, with every prompt sent in the same Claude chat.

1. Download an open dataset and attach the file. If it opens as text in the browser, save the page as a file.
2. Send with the file: "Tell me in two lines what is in this file."
3. Ask Claude for three ideas of what it could show, including 3D, animated or interactive figures.
4. Pick one and send "Build idea number [n]," filling in the number.
5. Check three values against the data and ask Claude to fix any faults.
6. Ask Claude to make the figure more interactive.